Which days of the month were heaviest for a tax-filing assistant, and how did traffic build toward the deadline? Its developer expects to download everything and sort it twice.

Claude Platform's Usage and Cost Analytics API (beta, header `anthropic-beta: analytics-usage-cost-2026-08-24`) answers each question through its ordering parameters. With `time_bucket_width=1d` alone, rows are split by UTC day but stay ranked by the `order_by` metric across the whole range, largest first unless `order=asc` is set. On the usage endpoint that metric defaults to `total_tokens`, so the heaviest days lead.

For the build-up, request chronological order:

```text
time_bucket_width=1d&order_by=time&order=asc
```

`order_by=time` returns one bucket after another. The newest bucket comes first by default, and `order=asc` puts the oldest first. When grouping yields several rows per bucket, the largest rows come first inside each one.